A new SSH host that Claude Desktop on Windows reaches with its built-in client isn't always held on that client afterward. It stays free to use the OpenSSH client if Windows refused to start `ssh.exe`, if the `sshClientPath` program gave no answer, if the app couldn't read its record of earlier connections, or if the launch hadn't yet loaded configuration from a bootstrap server or the Enterprise Admin Console. These count as temporary causes, unlike others that keep a host on the built-in client while `sshTransport` is unset or `auto`.